**What kind of key do I need to fetch a Claude project's tags?**

An organization-level Admin API key that has the `read:project_tags` scope. That is the credential accepted by Get Project Tags, the Claude Admin API endpoint at `GET /v1/organizations/apps/projects/{claude_project_id}/tags`. Check both parts when you pick a key: it must be an Admin API key at the organization level, and its scopes must include `read:project_tags`.

With curl, the key goes in a bearer header:

```bash
-H "Authorization: Bearer $ANTHROPIC_API_KEY"
```

The key doesn't replace the other requirements. The project tags Admin API is in beta for eligible Claude Enterprise organizations, and each request also needs `anthropic-beta: ce-project-tags-2026-10-09`.